# Briefing for Owners: enabling Claude Science collaboration

On Team and Enterprise plans, an Owner controls which kinds of sharing are on. Those choices shape how far members can use Claude Science, now part of Claude, to share analyses, write up results together, and build on common projects, skills, and plugins.

**Chats with code.** Before a member can share a chat in which Claude ran code, each of these must be on under **Organization settings > Data and privacy**:

- **Share chats**
- **Share chats that use connectors**
- **Share cloud sessions**

The second setting applies even to a chat that never used a connector.

**External recipients.** **Share chats externally** is off by default. Members can't share a chat beyond the organization until it is on, in addition to the settings above.

**Continuing a colleague's work.** Where HIPAA compliance isn't enabled, a member of a Team or Enterprise organization can build on a Claude Science chat that someone in the same organization shared. The member opens the chat on a computer and starts a chat of their own, either with **Continue in your own chat** at the bottom or by opening a figure or table, clicking a part of it, and sending a comment. Claude receives that comment in the member's new chat.